After tidying up old credentials last week, Dana, an IT lead at a design agency, brings up a new machine to serve her developers' coding sessions. The process exits right away every time, and she wonders whether the cleanup or a copy-and-paste slip broke it.

Her machine is a runner in a Claude Code self-hosted environment, which runs cloud sessions inside her own network and is in public beta on Team and Enterprise plans. The environment secret is one of the things to check when a runner keeps exiting at startup. If the secret was revoked or mistyped, the runner prints a line that contains this text:

```text
RegisterRunner auth failed
```

Dana can look for it in the runner's standard output and standard error, her container logs, or the file set with `--log-file`. If it appears, she should check whether she revoked or mistyped the secret before restarting again.